Checkpoints, as described in Anthropic's "Zero Trust for AI Agents" guide, capture the state before each edit so that it is possible to roll back to a known-good state. The rollback is done with the rewind feature, which is triggered by pressing Esc+Esc or entering `/rewind`. Rewinding can restore code changes, conversation state, or both, and each can be restored independently of the other.